Ramp Router, the AI router powered by Claude in the Claude Marketplace, reports on AI usage and spend as well as routing requests. Its listing says that it gives teams a clearer view of both. Teams can see which models are being used and what that usage costs, which lets them identify opportunities to optimize.